Turning off tracing in the google-cloud-sdk package of Anthropic's TypeScript SDK does not require the client option `openTelemetry: false`. The native OpenTelemetry support that shipped in release 0.1.0 on 2026-10-14, which creates spans through an app's registered global tracer provider and adds trace context headers to requests, has a second off switch. That switch is `ANTHROPIC_OPEN_TELEMETRY`, set to `false`:

```
ANTHROPIC_OPEN_TELEMETRY=false
```